**`FakeClient` in the scaffold's verify step**

`FakeClient`, from `commerce_common.testing`, drives the smoke test in the verify step of `/scaffold-commerce-agent` (commerce-builder plugin, anthropics/commerce-agents). After running the project's linter, and its type checker when there is one, the command constructs the agent with the stub backend and this client:

```python
FakeClient([text_message("hello")])
```

It sends one message and asserts that a `text_delta` event comes back. On a service, the message goes through the chat route and the session is loaded again; a transcript holding the turn proves the session store. Given credentials, one turn also runs on the real client.